A hook program may live at one path on macOS and another on Windows or Linux, while a Claude Code hook set for the whole organization in the Enterprise Admin Console reaches all three systems equally. If the organization has a parent organization, the way to handle differing paths is to pick a group in which every developer uses the same operating system and set the hook in that group's policy. Hooks from the console require Claude Code 2.1.336 or later.